# Design note: delegating admin access through custom roles on Claude Enterprise

Claude Enterprise plans let an organization delegate specific admin access, such as billing or user management, through admin permissions on a custom role. The interface that a delegated member sees follows from those permissions, and the tests should be planned around it.

**Scope of the settings area.** In organization settings, the member sees only the sections that their admin permissions cover. Everything else is hidden from their settings. Instructions written from an Owner's view may therefore mention sections that a delegated admin can't find.

**View access.** A member with view access sees pages as read-only, with the controls disabled. This level suits someone who needs to read a setting without changing it.

**Analytics.** Members with Analytics access view analytics in Settings > Analytics, not in organization settings. Point them there when announcing the role, since looking in organization settings won't turn it up.

**Test plan.** After migrating members to custom roles, verify the admin views above along with ordinary feature access. Test a restricted member, who should not have a given feature, and a granted member, for whom it should work normally. Then cover members in multiple groups, members with no group, and new members joining via SSO. Owners can also check a member's group assignments on the Members page and the roles assigned to those groups on the Roles page.

**Timing.** Schedule tests with a margin, because a role change may take up to 15 minutes to take effect across the platform and may require a browser refresh.